**Why a newly released lookup never appears**

An auction house's vendor announced a new price-history lookup on its remote server, yet the bidding assistant never uses it, and replies no longer report what the server offers. Some time earlier, a developer had pasted a fixed list into the request.

That list is a pin in the Claude API's MCP connector (beta, with `mcp-client-2026-09-15` or `mcp-client-2026-11-21`). Once an `mcp_toolset` has a `tools` array, the API stops asking that Model Context Protocol (MCP) server for its tools and returns no `mcp_tool_listing` block for it. The toolset consists of exactly the pinned entries, with `default_config` (set-wide settings) and `configs` (per-tool overrides) applied:

```json
{
  "type": "mcp_toolset",
  "mcp_server_name": "example-mcp",
  "default_config": { "enabled": false },
  "configs": { "echo": { "enabled": true } },
  "tools": [
    {
      "name": "echo",
      "description": "Returns the text it receives.",
      "input_schema": {
        "type": "object",
        "properties": { "text": { "type": "string" } },
        "required": ["text"]
      }
    }
  ]
}
```

To pick up the new lookup, send a fresh unpinned request, copy the returned entries, and enable the tool in `configs`.